**I assumed that any assignment to `runner.params[:messages]` in the Anthropic Ruby SDK's tool runner puts me in charge of the history. Is that right?**

Only in certain places. The Ruby tool runner (beta) loops over Claude's tool calls and normally manages the conversation for you. Reassigning `runner.params[:messages]` takes over that message history only when the assignment happens inside an `each_message` or `each_streaming` block. The same reassignment outside those blocks doesn't count as a takeover.

A similar rule covers `feed_messages`, the helper for injecting follow-up messages: inside one of those two blocks it takes over the history, while calling it between `next_message` steps does not.